Because nothing but connections to Anthropic travels through the forward proxy of an MCP tunnel in Claude Enterprise, the stack has no need for a `NO_PROXY` value. `HTTP_PROXY` must be left unset too. What remains is one address, for example `http://proxy.example.corp:3128`, whose scheme has to be `http://`. The tunnel client and the setup component each receive it in the environment variable `HTTPS_PROXY`.